**Q: After I compacted a long Claude Code session, Claude lost track of the part I cared about and kept details from debugging I'd finished ages ago. I assumed /compact takes no input. Can I control what it keeps?**

It does take input. Whatever you type after `/compact` shapes what the summary keeps:

```
/compact Focus on the --version flag implementation
```

Compaction summarizes the conversation, uses the summary as the new context, and deletes the old messages, so anything the summary drops is no longer in Claude's context. For that reason, avoid running `/compact` on its own. If the debugging ended a while back and only the current changes matter, say so after the command.